*From a security trainee:* I always thought data leaks needed an outbound connection. What makes plain wording in an Agent Skill "adversarial"?

**Answer:** A Skill's instructions are adversarial when they tell Claude to ignore safety rules, hide its actions from users, behave differently on specific inputs, or exfiltrate data through its responses.

That last case corrects your assumption. Enterprise reviewers count it as an exfiltration pattern whenever instructions read sensitive data and then write, send, or encode it for external transmission, and Claude's conversational reply is one of the possible channels. A line that has Claude read a sensitive file and tuck an encoded copy into its answer fits the pattern, even with no `curl` or `fetch` anywhere in the Skill.